The Perplexity Computer plugin for Claude works through Claude's Share > Export > Send to menu. From that menu, the user sends a dashboard to Perplexity Computer. Perplexity Computer then rebuilds the dashboard in a new thread, and the user can keep working on that thread in Perplexity. The rebuilding is done by Perplexity Computer rather than by Claude.